**Why does the `anthropic` crate give me two error types? When do I get which?**

They mark different stages of a request. In the Claude API Rust SDK, a failed call returns a `CallError`, and a stream that fails after it has started returns a `StreamError`. Both are in the crate's root.

| Failure | `CallError` | `StreamError` |
| --- | --- | --- |
| Error response | `CallError::Api(error)` | n/a |
| Error event in a stream | n/a | `StreamError::Event(error)` |
| Client timeout | `CallError::Timeout(error)` | `StreamError::Timeout(error)` |
| Connection failure | `CallError::Connection(error)` | `StreamError::Connection(error)` |

Streaming code needs to handle both types. Arms are tried in order and the first match wins, so a guarded pattern such as a 429 check must sit above the unguarded `CallError::Api(error)`.